Watching the console is how a user follows the Accounting Email Listener, the Python script in the email-agent demo of the anthropics/claude-agent-sdk-demos repository that labels accounting mail in Gmail. Lines such as `Found 3 new accounting-related email(s)` and `Next check in 5 minutes...` appear as it works, and each labeled message is shown with its subject and sender. To shut it down gracefully and see a count of all emails processed before it exits, press `Ctrl+C`.